The canva-creator skill in Anthropic's small-business plugin gives Claude this pattern for getting a product photo into a Canva autofill image field:

```
POST /v1/asset-uploads
GET /v1/asset-uploads/{job_id}
POST /autofills
```

The first call uploads the photo. The second is polled until `status == "success"`, after which Claude extracts `asset.id` from the response and passes that exact ID into the image field. The third call waits until every image field has a confirmed `asset.id`. Passing the upload's `job_id` in place of `asset.id` yields a placeholder landscape.